**I figured the bash and zsh completion setup for `ant` would be the same line with one word swapped. True?**

Not quite: the shell name changes, and so does the destination file. For the `ant` CLI, the Claude API's command-line tool, bash completion is written to `/etc/bash_completion.d/ant`:

```bash
ant @completion bash > /etc/bash_completion.d/ant
```

The zsh script goes to a file named `_ant`, with a leading underscore, in the directory given by `${fpath[1]}`:

```bash
ant @completion zsh > "${fpath[1]}/_ant"
```

In zsh there is a follow-up step. Restart the shell, or run this instead:

```bash
autoload -U compinit && compinit
```